**No request form for Enterprise Frontier Safeguards on Anthropic-managed Google Cloud?**

*I've spent an hour hunting for the form to request Enterprise Frontier Safeguards access. Our company is approved, and our customers' traffic runs on Claude Models on Google Cloud (Anthropic managed). Am I missing it?*

You can stop looking. An approved company doesn't need to request access to Enterprise Frontier Safeguards (EFS) on Claude Models on Google Cloud (Anthropic managed), and the same holds on Claude Platform on AWS. Two actions get the setup started. First, an admin accepts the terms. Second, you contact your Anthropic account team for the remaining setup steps. Hold off on those remaining steps until the team confirms that your organization can offer EFS to your customers.